A window of 24 to 48 hours is what a plant works against, under time pressure, once suspect parts have reached a customer. So that no one has to remember the customer notification as a separate job, its draft follows directly from containment whenever parts are located at or past a customer. The draft states the required content and the contractual clock at the top. This is the escape notification step of `ncr-writeup`, the nonconformance report skill in Anthropic's Claude for Manufacturing plugin, which holds that a missed window is worse than the defect itself.